Malformed JSON occasionally crashes a karaoke venue's song-request sorter, which runs on claude-haiku-4-5-20251001. The developer retries until a reply parses and assumes that a proper fix means upgrading to a newer model family first.

The current model already supports structured outputs, the Claude API feature that constrains a reply to a JSON schema. Six Claude 4-series model IDs are supported:

- claude-haiku-4-5-20251001
- claude-sonnet-4-6
- claude-opus-4-5-20251101
- claude-opus-4-6
- claude-opus-4-7
- claude-opus-4-8

The developer can stay on the Haiku model, describe a song request as a schema with `"additionalProperties": false` on each object, and send it with the request. One caution applies to all six IDs: they fall among Claude 5.5 and earlier models, where some schema rules and limits differ from those of later models.